The `fallbacks` field on a beta Messages request switches on server-side fallback in the Claude API. When a safety classifier refuses the request, the API runs it again on another model and returns a single response. No other outcome triggers the retry, and the beta header alone does nothing: a request that omits the field never falls back. The feature is in beta on the Claude API and on Claude Models on Google Cloud (Anthropic managed). With the `server-side-fallback-2026-07-01` beta, this value lets the refusal's category select the model:

```json
"fallbacks": "default"
```